**Q: We built on the beta versions of these Claude Platform features. Now that computer use, the Skills API, and the Files API are generally available, our integration should keep running while we move over, right?**

Right. When computer use, the Skills API, and the Files API became generally available on the Claude Platform, Anthropic said: "Existing beta integrations keep working while you migrate."

General availability brought several changes you would be migrating toward. The updated computer use tool lets Claude take several actions per turn, the Skills API is simpler for uploading and versioning your own skills, and the Files API gained automatic file expiration, 5x higher rate limits, and 1 TB of storage per organization. Anthropic pointed developers to the documentation for each to get started.